**Honestly, most of our bug fixes are tiny, so I don't see why I'd hand them to Claude Tag. What does it save us?**

The saving is in the investigation. A bug reported in an engineering channel often stays open until an engineer can put planned work aside, reproduce the problem and track down the cause. That digging is usually most of the work, and the code change that follows is small. With Claude Tag (Claude added to the channel as @Claude) and the repository connected, a reply to the report hands Claude the reproduction and the search for the cause, and it opens a draft pull request. The engineer's part becomes reviewing that draft and deciding whether it merges.